Not every unfinished review in Claude Code's Code Review needs to be restarted by hand. When a review session on a GitHub pull request is cut off and Code Review has already queued another review of that commit, you only have to wait. To tell whether this is your case, read the summary of the **Claude Code Review** check run before commenting `@claude review` or clicking **Re-run**. The wording to look for is "The review session was interrupted before it could finish. A new review of this commit has been queued automatically."